**Auth and Server Card flags in the MCP Inspector CLI**

`--use-stored-auth`, `--stored-auth-only`, `--relogin`, `--no-revoke`, `--wait-for-auth`, `--list-stored-auth`, `--print-handoff`, `--dpop` and `--oauth-debug` are the MCP Inspector's CLI-only auth flags. A second CLI-only pair covers Server Cards: `--server-card <url>` and `--card-var <key>=<value>`. Both groups require the CLI client, chosen with `mcp-inspector --cli`, and are not defined by the web or TUI clients.